**Q: I've got a pitch coming up and I'd love a quick picture of who's been buying whom in one sector lately. Does the S&P Global Plugin have anything for that?**

Use Industry Transaction Summaries, one of the skills in the S&P Global Plugin from the anthropics/financial-services repository. It summarizes recent M&A and deal activity, either within a sector or for one specific company, and draws on S&P Capital IQ transaction data. The README calls it useful for market mapping, pitch preparation and competitive intelligence. You need an S&P Global LLM-ready API subscription to use it. A request can be as short as the README's example prompt: "Summarize recent transactions in the data infrastructure space".